`Anthropic::MessageParam::Variants` is the Sorbet type to use for the three message role classes (user, assistant, system) in v2 of the Claude API Ruby SDK, which uses API version `2026-10-21`. The beta name is `BetaMessageParam::Variants`. It is needed because `Anthropic::MessageParam`, used as a Sorbet type, stops accepting an instance, and `MessageParam::OrHash` has been removed. Each role class offers an `OrHash` of its own.

```ruby
Anthropic::MessageParam::Variants
Anthropic::UserMessageParam::OrHash
```